The head of business intelligence at a retailer has years of knowledge scattered across written documents, old queries and dashboard setups. He wants to know whether an analytics tool in Claude can learn from material that already exists. According to its Claude marketplace listing, the WisdomAI plugin does. The listing says that business context strengthens continuously as WisdomAI learns from six kinds of input: documents, query logs, catalogs, semantic layers, dbt and BI metadata. The word "continuously" matters for his planning, because the listing presents the learning as ongoing. This context feeds the answers, since the listing also says that WisdomAI selects the right context for each question at runtime.